**My understanding is that dropping bad thinking cleans up the conversation on Anthropic's side, so I only need it on the retry. Is that right?**

No, nothing gets repaired. On the Claude API, `prefix_mismatch_behavior` (a beta setting enabled by the `thinking-binding-controls-2026-08-01` header) governs only the request that contains it.

Suppose you reworded a tool description partway through a Claude Sonnet 5.6 conversation. Thinking blocks produced under the old description now fail the prefix check, which compares each block's preceding `system`, `tools`, and messages with what its signature recorded. A retry with `"drop_block"` succeeds, but those blocks remain invalid whenever you send them again while the new wording stays. Omit the setting next turn and Claude Sonnet 5.6 returns the 400 again. Keep sending `"drop_block"` on that conversation's later requests, bearing in mind that dropping thinking can cost more.